**I put the beta header on the HTTP call that creates my agent. The later session calls can skip it, since the agent is already set up, right?**

No. In Claude Managed Agents, which is in beta, the header belongs on each request to a Managed Agents endpoint, so one opt-in at creation time does not cover later calls. When you build raw HTTP requests yourself, include this line whether you are creating an agent, creating an environment, or starting a session:

```
anthropic-beta: managed-agents-2026-04-01
```

There is one override. When the documentation page for the specific feature you are calling gives other header instructions, those instructions take priority over this default, so check the feature's page before you reuse the line.